After lunch, engineers reopen a code-editor plugin, ask a question about their repository and wait longer than usual. Follow-up questions are quick. The same company also runs an unattended weekly job that summarizes commits, and its first Claude API call is just as slow.

Both are first requests after a quiet spell, when there is no cached prefix to read. Pre-warming the prompt cache, which means getting the prefix cached before the real request arrives, targets exactly that gap.

It fits only one of the two cases. Pre-warming should be used where a user actually sees the first request's wait, which is true of the plugin and not of the weekly job. It is also billed, so the proposal should put its cost next to the seconds it saves. A longer cache duration or keep-alives are the options to compare it against.